**Decision guide: matching a signing question to a Signeasy tool**

According to its Claude marketplace listing, the Signeasy plugin shows which contracts need your action, which are waiting on others and which have been completed, along with who has signed and who is still pending, so that you can keep up with contract workflows without switching tools. The pairings below match each need to the tool whose name fits it most closely.

**If you want to know whose turn it is,** look at `signeasy_pending_for_me` for your own side and `signeasy_pending_for_others` for everyone else's.

**When the question is about a state,** three list tools are named for one state each: `signeasy_list_pending`, `signeasy_list_signed` and `signeasy_list_expired`. A further tool, `signeasy_get_pending_details`, is named for the details of what is pending.

**For the people attached to a document,** the matching name is `signeasy_get_document_signers`. The other document tools are `signeasy_list_documents`, `signeasy_list_document_sources` and `signeasy_get_document_download_url`.

**Where templates are the subject,** the plugin has two tools, `signeasy_list_templates` and `signeasy_get_template_details`.

**To start or stop a request for signatures** rather than check on one, the relevant names are `signeasy_create_signature_request`, `signeasy_create_signature_request_preview` and `signeasy_cancel_request`. The second of these differs from the first only by the added word "preview".